**Giving Claude one fixed client for a directory listing**

Priya builds a remote MCP server for a bike-rental booking service. She has created one client ID and secret for Claude in her authorization server and wants new sign-ins to use that pair.

The fit is Anthropic-held client credentials (`oauth_anthropic_creds`), which can't be used with a URL pattern. While submitting the connector in the Claude developer portal, she fills in the **How users authenticate** section:

1. Under **Authentication requirement**, select **Always required** or **Required when the server asks**.
2. Under **Authentication methods**, find the **OAuth sign-in** card, or click **Add OAuth sign-in** if there's none.
3. Under **OAuth client**, select **Anthropic-held client credentials** and enter the ID in **Client ID**.
4. Under **Client secret**, select **Anthropic holds a client secret** and enter the secret.

Users still see her standard OAuth consent screen when they connect.